For completion matching in the Model Context Protocol (MCP), version 2026-07-28, the server is told which argument is being completed and what value to match against. With an argument called `language` and the value `py`, the client puts the first string in `name` and the second in `value`, and neither may be missing. Together they form the `argument` parameter of a `completion/complete` request.

```json
{"name": "language", "value": "py"}
```